An IT director keeps hearing from people across campus who want an AI coding tool, and she wants to know how another university began offering one. Syracuse University faced the same demand for Claude Code. Jeff Rubin, the university's Chief Digital Officer, said in Anthropic's customer Q&A that Claude Code was the number one request Syracuse got from its community every single day. The university did not open it to everyone at once. At the time of the interview, it had just turned on Claude Code for its IT staff as a pilot, and Rubin described the uptake as immediate. Syracuse's approach, as he described it, began with the IT staff while requests from the wider community kept arriving.